A community or third-party MCP server, Tier 2 on the access ladder that the Claude for Manufacturing plugin uses to choose how to connect a plant's system, is faster than building a connector. It will see the customer's production data, though, so the ladder requires "a real security review, not a glance." The evaluation answers seven checks: publisher, maintainer and last change; licence and dependencies; transport; where it runs and who hosts it; read-only enforcement; requested scope and where data is sent; and who owns the security review. Where the listing does not say, the answer is *not found*.